**Q: Last spring I bought some prepaid Claude API credits and barely used them. Now I've also linked my Claude Max plan. What happens on the day the Max allowance hits zero? Do I have to flip a switch?**

No switch is needed. The monthly API credits that come with Claude Max, Ultra, and Team plans are spent first. Once they're gone, requests from the linked Claude Console organization carry on against the credits you purchased.

If auto-reload is turned on, it adds credits to that purchased balance. Keep in mind that auto-reload looks only at the purchased balance: it reloads when that balance reaches your threshold, even if included plan credits remain. Requests stop only when the organization has no credits left at all.